**Q: New to AWS here. I made my account through "Sign up for AWS (new)". Do I need to touch organization policies before connecting an Enterprise Frontier Safeguards bucket?**

Yes. An account created that way belongs to an AWS organization whose policies AWS manages. They include a resource control policy (RCP) named `ManagedAccountResourceControlPolicy`, with the statement `DenyAnyoneOutsideMyOrgAndAWS`. It blocks Anthropic from assuming your IAM roles, so customer-owned storage for Enterprise Frontier Safeguards (EFS, in beta) needs an exception for Anthropic's AWS account. Read AWS's "Managed policies for your organization" page before trying to change it.

For accounts created any other way, ask the team that manages your AWS organization's policies whether an RCP denies AWS STS actions to outside principals. Ask early, because another team often makes the change.